**Finding the answers an agent mock gave**

After a Claude Code plugin eval run finishes with no error and no abort, the model-generated replies from `type: agent` MCP mocks are kept so you can reuse them. Each one belongs in a `.replay/<server>/` directory next to the mock that produced it. To see which recording goes where, go to the results directory of `claude plugin eval` (v2.1.269 or later), open `mock-recordings/`, and read `ADOPT.txt`.